**Config backups in Claude Code 2.1.20**

Config backups in Claude Code were changed in version 2.1.20, released on January 27, 2026. Each backup became timestamped, and the backups were rotated so that the 5 most recent were kept. The stated purpose of the change was to prevent data loss.